**Q: Cron or something built in? We have a digest that should go out each morning from our self-hosted Claude Managed Agents server.**

The built-in choice is a scheduled deployment. It runs an agent at set times, your server starts a new session for each run, and you have no scheduler of your own to maintain. Repeating work like your digest or a nightly report is what it's for.

Cron wins in one case. If your own authorization service replaces the built-in roles, scheduled deployments aren't available, and any existing ones stop running without an alert. In that setup, have cron or a similar scheduler start each session.

Self-hosted Claude Managed Agents itself is available by request through your Anthropic account team.